The approve button in a newsletter platform sends the single word "go" to a Claude Fable 5.2 agent. The agent may just have described three possible next steps, such as rebuilding a subscriber segment, sending a test issue, or scheduling the real one. The word names none of them.

When telling Claude Fable 5.2 to keep going, state exactly what you want done. A bare "continue", a "go" or a thumbs-up should give way to a sentence that names the action. Anthropic's example is a reply like this one:

```text
Yes, run the migration on the staging database
```

For the newsletter product, the button can assemble a comparable message from the pending action, for instance "Yes, send the test issue to the editors' list." Free-text replies from staff should be just as explicit about the action and its target.